Searching for how to reach Claude through Amazon Bedrock, Elif finds two nearly identical names and can't tell which one her crop-planning assistant for farmers needs. Her existing code is written around the `Converse` API.

The two paths serve different interfaces:

- **Claude in Amazon Bedrock (`bedrock-mantle`)** serves the Messages API at `/anthropic/v1/messages`.
- **Claude on Amazon Bedrock (`bedrock-runtime`)** is for the `InvokeModel` and `Converse` APIs and for SDK clients such as `AnthropicBedrock`.

Since Elif's assistant calls `Converse`, `bedrock-runtime` is her path, and it would still be if she used `InvokeModel` or the `AnthropicBedrock` client. A project that sends Messages API requests to `/anthropic/v1/messages` belongs on `bedrock-mantle`. On either path, her code authenticates with the cloud platform's credentials, as all code calling Claude on a cloud platform does.